**Watching retrieval metrics before the run ends**

Interim scores appear at items 10, 20, 30 and onward during the retrieval evaluation in Anthropic's July 2, 2024 Claude Cookbook guide on retrieval augmented generation (RAG). Each update starts with "Processed", gives the count out of 100, and lists the current averages for precision, recall and Mean Reciprocal Rank (MRR). At 60 of 100 items, the recorded Level 3 run (summary indexing plus re-ranking) stood at 0.4444, 0.7194 and 0.8889 respectively. The updates are printed during a call to the guide's Python function `evaluate_retrieval`.